A startup founder has a small team and a scheduling product to ship. She must decide whether to begin with one AI worker or a coordinated group of them. Anthropic's article "Building multi-agent systems: When and how to use them" (January 23, 2026) closes with advice on choosing between single-agent and multi-agent systems: "Start with the simplest approach that works, and add complexity only when evidence supports it."

A single-agent system runs one LLM in one context window with all the tools. A multi-agent system splits the work across agents with separate contexts, which adds capacity but costs more tokens and coordination. Anthropic says it has seen teams invest months in elaborate multi-agent architectures, only to find that improved prompting on a single agent achieved equivalent results. Following the advice, she would build one well-designed agent with appropriate tools first and add agents only once evidence supports them.